**How to take a Bubble app from a Claude chat to launch**

These steps use the Bubble MCP, the beta connection through which Claude builds apps in a Bubble account.

1. **Know the costs.** Building through Claude does not use Bubble AI credits, although the usage limits of your Claude plan may apply. Bubble says getting started is free.

2. **Choose a starting point.** Ask Claude to create a new app in your Bubble account, or have it connect to one that already exists there.

3. **Describe what you want.** Tell Claude which screens the app needs and how its logic should work. Claude builds them and shares preview links, which let you follow the app as it develops.

4. **Review the result in the Bubble editor.** Bubble calls itself a fully visual app builder that needs no code. Whatever Claude builds remains visible and editable in the editor, where the app's logic reads as plain-language steps. If something is off, you can fix it yourself, and you can go on changing the app long after the chat has ended.

5. **Plan web and mobile together.** The web app and the iOS and Android apps share one backend.

6. **Launch from the editor.** According to Bubble's Claude marketplace listing, you deploy from the Bubble editor in one click. Publishing to the App Store and the Google Play Store also happens from the editor.